The `/pre-meeting` skill in Anthropic's Claude for Financial Advisors plugin keeps the prep document silent when portfolio analytics are left out because the advisor didn't agree to a save. Nothing in the Data Note, the Executive Summary or Portfolio Review says that they were omitted or why, because such a line would tell readers that something is still owed when nothing is. The one explanation comes in the close, the final chat message, as a single line telling the advisor that the analytics run only on a saved portfolio and what saying yes would do.